# Worked example: what role does a service account hold in a workspace?

An organization administrator wants to know which role a particular service account has in a particular workspace. The Claude API answers this through Get Service Account Workspace Member, called with an `org:admin` OAuth access token (an Admin API key is not accepted).

The administrator fills in two string path parameters, the workspace's ID as `workspace_id` and the service account's ID as `service_account_id`:

```
GET /v1/organizations/workspaces/{workspace_id}/service_accounts/{service_account_id}
```

An `anthropic-version` string header may be added, but it is optional.

A successful call returns a `ServiceAccountWorkspaceMember` object, which is the membership record. A sample 200 response, with placeholder IDs, looks like this:

```json
{
  "created_by_actor_id": "created_by_actor_id",
  "implicit": true,
  "service_account_id": "service_account_id",
  "type": "service_account_workspace_member",
  "workspace_id": "workspace_id",
  "workspace_role": "workspace_admin"
}
```

The answer to the administrator's question is in `workspace_role`, which gives the service account's role in the requested workspace. In this sample the value is `"workspace_admin"`. The `type` field reads `"service_account_workspace_member"`, and the record also carries `service_account_id`, `workspace_id` and `created_by_actor_id`.

The boolean `implicit` deserves a second look. When the request targets the default workspace and the service account has no explicit membership there, the endpoint returns the implicit membership, marked `implicit: true` as in this sample. Had someone explicitly added the service account to the default workspace, the endpoint would return that explicit membership with its assigned role.